A screenshot of the cloud console was the first idea that a developer at a farm-equipment rental app had for showing Anthropic that a Google Cloud project is theirs. The company wants its approved Anthropic program to apply where its booking assistant calls Claude.

The supported way is a linked cloud account, available for an AWS account, Google Cloud project, or Azure subscription. Setup runs in three stages:

1. **Identify the account.** Its ID goes into the Verification Portal, where organizations request Anthropic's programs.
2. **Grant verification access.** Anthropic gets read access that differs by cloud, and you can remove it later.
3. **Verify.** The portal checks the result, and you end with an account that shows as Linked.

Only someone who administers the account can run the setup in the cloud, which is what makes it proof. Check for reasons to wait first, because only Anthropic can unlink an account.